Providing EFS to your own customers is a different task from using it yourself on Amazon Bedrock, and it has separate instructions. EFS stands for Enterprise Frontier Safeguards, a beta on Bedrock. The setup page for using EFS on Bedrock is the wrong one for the customer-facing case. A company in that position should follow "Offer Enterprise Frontier Safeguards on Amazon Bedrock" instead.